Retiring a pirate persona from a children's bedtime-story app sounds simple: blank out everything about the storyteller and fill it in again later. The developer plans to empty its instructions, its description, its name and its model in a single request.

Half of that plan is possible in Claude Managed Agents (beta). In an agent update, `model`, `system`, `name` and `description` are each replaced with whatever new value is sent. Only `system` (the system prompt) and `description` can be cleared, by passing `null`, which is `None` in the Python SDK. Every agent needs a `model` and a `name`, so those can be changed but never emptied.

```python
updated_agent = client.beta.agents.update(
    agent.id,
    version=agent.version,
    name="Storyteller",
    system=None,
    description=None,
)
```

This call drops the prompt and description, renames the agent, and preserves the model because `model` is omitted.